**Looking for Create connect token and not finding it**

An Owner preparing a Claude Enterprise deployment opens an existing MCP tunnel in claude.ai and sees that the **Connect tokens** section is absent. A **Beta token** or a **Beta** badge on the page would signal the same thing. The first move is to read the guidance on upgrading from research preview, because this is a research preview tunnel.